**One supported tool version is enough for true**

At least one supported version of a tool is all it takes for the Anthropic Terraform provider to mark a model as supporting the code execution tool or the web search tool. A true result therefore does not promise that the model works with every version. These two read-only Booleans, both named `supported`, come from the `anthropic_models` data source, under `items.capabilities.server_tools.code_execution` and `items.capabilities.server_tools.web_search`.

```text
items.capabilities.server_tools
  code_execution -> supported (Boolean)
  web_search     -> supported (Boolean)
```